**I'm filling in a feature-status table for our Claude setup. Do inference hooks go in the beta column?**

For a Claude Enterprise organization, no. Inference hooks came out of beta on October 20, 2026, so any table that still marks them as beta for Claude Enterprise describes the period before that date. Record the condition next to the status, because the announcement named Claude Enterprise organizations only. It made no statement about other organization types, such as Claude Console organizations, so don't copy the same status onto them. A precise row would read: inference hooks, out of beta since October 20, 2026, for Claude Enterprise organizations.